`zoom_video_sdk_api.h`, `zoom_video_sdk_interface.h` and `zoom_video_sdk_delegate_interface.h` are the three SDK headers that the Zoom plugin's Windows session join example includes for the Zoom Video SDK. After the includes, `main.cpp` declares `USING_ZOOM_VIDEO_SDK_NAMESPACE`. A fourth header, `<json/json.h>`, is marked optional because it serves only to parse the config file.

```cpp
// SDK headers
#include "zoom_video_sdk_api.h"
#include "zoom_video_sdk_interface.h"
#include "zoom_video_sdk_delegate_interface.h"

// JSON parsing (optional - for config file)
#include <json/json.h>

USING_ZOOM_VIDEO_SDK_NAMESPACE
```